Diego maintains an internal map of which routing settings depend on each secret used by Claude Code. After a secret is replaced, his map links to a dead identifier, and he wants a quick check of how many settings moved over.

The `ccr_agent_proxy_credential_rotated` activity in the Compliance API feed (`GET /v1/compliance/activities`) records a rotation, the replacement of a Claude Code agent proxy credential's secret material. `credential_id` is the replacement and `previous_credential_id` is the credential that was replaced. `destinations_repointed` counts the agent proxy destinations, and `rules_repointed` counts the agent proxy rules, that referenced the old credential and now reference the replacement.

```json
{
  "type": "ccr_agent_proxy_credential_rotated",
  "credential_id": "apc_01HX...",
  "previous_credential_id": "apc_01HX...",
  "destinations_repointed": 1,
  "rules_repointed": 3
}
```

Diego rewrites links from the previous ID to the new one and compares the counts with his map.